An infrastructure consultant manages two separate Anthropic organizations for a client. He copies a working provisioning script from the first organization to the second without changing the IDs, and the step that links the CI identity to Claude API access fails with a 400 error.

That step calls the beta Create Federation Rule endpoint, `POST /v1/organizations/federation_rules`, which checks what the request points to. The issuer named by `issuer_id` (the federation issuer whose tokens the rule accepts) and the service account named in `target` must both already exist in the same organization as the rule. Invalid references are rejected with a 400 error. The workspace reference is validated too. The fix is a matter of order and ownership: the issuer and the service account have to exist in the second organization first, and the request must carry that organization's own IDs for them and for the workspace.